# Design note: screenshot handling for a Claude computer use agent

**Context.** Our agent runs on Claude Opus 5.6 through the Claude API and returns screenshots to the computer use toolset inside `tool_result` content.

**Decision 1: the application resizes every screenshot.** The API usually downscales an image that is too large for the model. Screenshots and zoom images returned to the computer use and browser use toolsets are the exception: one that exceeds the model's limits produces a validation error. We therefore resize before returning. For other images where we prefer an error over downscaling, we set the `transformations` field on the image block.

**Decision 2: size targets follow the model's tier.** Claude 4.7 and later models, Claude Opus 5.6 among them, are high-resolution: 2,576 px on the long edge and 4,784 visual tokens, where a visual token is a 28×28-pixel patch. Nothing needs enabling, since this support requires neither a beta header nor a client-side opt-in. All other models are standard tier, limited to 1,568 px and 1,568 visual tokens. A model switch must update the resize target.

**Decision 3: spend resolution selectively.** The same image can consume up to about three times the visual tokens on a high-resolution model. Computer use, screenshot understanding and dense documents benefit from the added fidelity, so screenshots keep their detail within the limits. Images that do not need it are downsampled. Resizing before upload also lowers latency and simplifies workflows based on pixel coordinates.

**Decision 4: track the image count.** More than 20 images in a request brings a stricter per-image dimension limit. Screenshots nested in `tool_result` content count, as do images resent from earlier turns. If we move to Amazon Bedrock or Claude Models on Google Cloud (Google managed), the counter must include document blocks such as PDFs too.